If you want code on your lab's server or cluster restricted in which files and websites it can reach, pick the Claude Science (beta) connection method that sandboxes code by default: remote control. It is preferred over the other method, SSH, where shell commands have no sandbox, and you set it up by running a single command on that machine. Three limits apply on Team and Enterprise: the admin has to enable it, some organizations don't have it yet, and HIPAA organizations are excluded from using it.